`--token-version` takes an integer that the setup binary for Claude Platform MCP tunnels (research preview) checks before rotating the tunnel token. If the value is unchanged, the binary refuses to rotate. In a Docker Compose deployment with programmatic access, make the change in the `setup` service's command in `docker-compose.yaml` rather than on the command line, so that later setup runs keep the new value.

```text
Before: --token-version=1
After:  --token-version=2
```